Microsoft Foundry hosts Claude's beta Download Skill Version Content endpoint under the Foundry resource's own domain, with `/anthropic` placed before the `/v1/skills/...` path. Authentication uses an `api-key` header that carries the Foundry key. The request below downloads the chosen skill version's content as a zip archive.

```bash
curl https://$ANTHROPIC_FOUNDRY_RESOURCE.services.ai.azure.com/anthropic/v1/skills/$SKILL_ID/versions/$VERSION/content \
    -H 'anthropic-version: 2026-10-21' \
    -H "api-key: $ANTHROPIC_FOUNDRY_API_KEY"
```